**Accepted Extensions Track SEPs as a success criterion**

The Model Context Protocol (MCP) Filesystems Working Group counts one or more accepted Extensions Track SEPs (MCP proposals) among its success criteria. Those SEPs are to define scoped listing and directory traversal, server-side search, and the supported read, write and metadata semantics. Bulk reads, meaning reads of several URIs in one request, are explicitly included. The criterion asks for acceptance, and it can be met by one SEP or by several.